A product strategist wants a report on rival developer tools. The inputs sit in three places: her team's past research in Google Drive, the rivals' code on GitHub, and market figures on the web. She fears she needs a separate set of instructions for each place.

One skill is enough. A skill is procedural knowledge that teaches Claude a workflow, and a Model Context Protocol (MCP) server connects Claude to an external system. Anthropic's article "Extending Claude's capabilities with skills and MCP servers" (December 19, 2025) states that a single skill can coordinate multiple MCP servers at once.

Anthropic's illustration matches her case: a technical competitive analysis skill might search Google Drive for internal research, pull competitor repos from GitHub, and gather market data via web search. This works because connectivity and expertise are kept separate, which Anthropic says keeps the architecture composable.